Mei runs the Claude apps gateway for an engineering firm whose teams each share a pooled group budget, one budget for everyone in the group. A developer named Arjun belongs to both the platform group and the mobile group, and both managers ask Mei whose budget pays first for his usage.

Claude Code 2.1.319 added two settings to the Claude apps gateway for this case:

```
admin.pooled_conflict_rule
admin.pooled_priority_order
```

Together they set which pooled group budget pays first for a developer who is in several groups. Mei agrees with the two managers on an order and configures these settings on the gateway so that the agreed group's budget is the one that pays first for Arjun.